A **matching CA fingerprint** decides what happens to a corrected install's certificate authority (CA) on the wrong Claude Enterprise MCP tunnel, the other tunnel involved in a domain or ID mistake. When another install on that tunnel prints the same fingerprint as the corrected install, keep the CA there, since revoking it would make that install's requests fail immediately. When no install there prints it, an Owner opens the wrong tunnel's page and revokes the CA that has the corrected install's fingerprint.